A trade lawyer's feed reader has shown no new Treasury sanctions designations for a long time, and she suspects the subscription is broken. The Regulatory Source Catalog for the reg-feed-watcher skill, part of the regulatory-legal plugin in Anthropic's claude-for-legal repository, flags this source with ⚠️: the RSS feed for OFAC Recent Actions was retired on January 31, 2025. OFAC Recent Actions covers sanctions designations, general licenses and FAQs. Email is the supported push channel, through GovDelivery with the code USTREAS, and the page itself has a browsable list:

```
https://ofac.treasury.gov/recent-actions
service.govdelivery.com/service/multi_subscribe.html?code=USTREAS
```

She should subscribe by email at the second address and browse the first. The catalog's URLs were verified as of May 2026.